The two standing practices for an eval apply whatever an audit finds, including when it finds nothing wrong. One is maintenance as a living suite: production failure modes become cases, saturated items are hardened, and a drifting judge is re-calibrated. The other is periodic review by a strong model, which looks for labels that a reasonable person would dispute. Both suit evals comparing Claude models, prompts or configurations.